**Input bounds in the browser use tool are not API-enforced**

Each member of Claude's browser use tool (`browser_toolset_20260801`) can come with input bounds and output conventions. These are stated to Claude, but the API does not enforce them. The executor, meaning the application code that runs each call, therefore has to validate inputs itself, including checking coordinates against its viewport. Applying the output conventions when producing results is also the executor's task.